**Decision guide: lower effort, or show the clock?**

You run a single Claude Opus 5.5 agent at `medium` effort, the model's default, and want it to finish sooner. Two levers are available. One is dropping effort to `low`. The other keeps `medium` and adds two prompt changes: an elapsed-time clock such as `[elapsed 252s]`, and the sentence "Time matters here: do not spend time that can be avoided, and the earlier a correct result is obtained, the better."

Anthropic measured both on DRACO (deep research tasks), HLE (Humanity's Last Exam, expert-written questions) and an internal set of physics problems.

| Comparison | DRACO | HLE | Physics set |
| --- | --- | --- | --- |
| Points lost at `low` against plain `medium` | 13.3 | 3.4 | 14.0 |
| Time saved at `low`, typical task | 84% | 30% | 47% |
| Points by which `medium` with the changes beats `low` | 9.2 | 2.5 | 11.0 |

**Choose `low` effort** when speed and cost dominate and you can absorb the score drop. It saved more time and money than the sentence and clock did.

**Choose the sentence and clock** when quality matters more. They are the gentler tradeoff: the score stays higher, though the typical task took 1.2 to 3.2 times as long as at `low`. On DRACO, the changes alone cut the typical task's time by 47% and its cost by 60%, for 4.1 points.

Read the time figures as ratios between configurations. Tool speed determines part of an agent's wall-clock time, and your tools will run faster or slower than the ones in these runs, so no minutes are given.